**Q: I want Claude to follow my personal commit style in cloud sessions, but I don't want to push my quirks into the team's repo. Any way around that?**

Yes. In an Anthropic-hosted environment, add a setup script, which runs before Claude starts working, and have it write `~/.claude/CLAUDE.md`. Claude Code loads that file as user instructions in the cloud session. This example sets a commit-message preference:

```bash
#!/bin/bash
mkdir -p ~/.claude
cat > ~/.claude/CLAUDE.md <<'EOF'
Use conventional commit messages.
EOF
```

Put the script on one of your own environments rather than a shared one. The `~/.claude/CLAUDE.md` on your own machine doesn't carry over, which is why the script has to create the file inside the session.